**Some IDs in a chat's `generated_files` array start with `claude_file_`. Do I need to rewrite or filter them before calling the Compliance API's download endpoint?**

Send them as they are. The December 28, 2026 Claude Platform release notes stated that the Compliance API's generated-file download and metadata endpoints accept every ID in a chat message's `generated_files` array, and that integrations sending these IDs to the file endpoints don't need to change.

Earlier trouble with that prefix came from a bug. Until December 11, 2026, both endpoints rejected IDs beginning with `claude_file_` and returned a 400 error:

```
Invalid claude_gen_file_id format
```

Exports run while the bug was active could miss files, so older exports may be incomplete even though your code was correct.